**What is lost when a connector's authentication method changes**

A stored secret and the app details saved for **OAuth (pre-registered app)** don't survive a switch of authentication method on a Claude for Government connector. For example, moving a connector away from **Header (shared secret)** clears the secret it held. An administrator makes this change, like any other change to a connector's link with its MCP server, by editing the connector on the **Connectors** card.